**Does a dynamic workflow in Claude Code cost about the same in tokens as a normal session? And could my very first one start without my knowing?**

The token use is not comparable. Anthropic warns that dynamic workflows, which run many subagents in parallel, can consume substantially more tokens than a typical Claude Code session. Its advice is to begin with a scoped task so you get a feel for how much usage your own work draws. As for surprises, the first time a workflow triggers, Claude Code displays what is about to run and asks for your confirmation.